A community radio volunteer, Gareth, wants a Linux program to play a recorded station jingle into a video session as though someone were speaking into a microphone.

The Zoom Video SDK for Linux does this through virtual audio injection. The Zoom plugin's SDK architecture guide, in anthropics/knowledge-work-plugins, has him implement `IZoomVideoSDKVirtualAudioMic`, store the `IZoomVideoSDKAudioSender*` passed to `onMicInitialize`, and send PCM audio in `onMicStartSend`:

```cpp
class MyMic : public IZoomVideoSDKVirtualAudioMic {
    IZoomVideoSDKAudioSender* sender_;

    void onMicInitialize(IZoomVideoSDKAudioSender* sender) override {
        sender_ = sender;
    }

    void onMicStartSend() override {
        char* audioData = LoadPCMAudio();
        sender_->Send(audioData, length, 32000);
    }
};

session_context.virtualAudioMic = new MyMic();
```

The third argument of `Send` is the sample rate, and the plugin's example passes 32000. The sender is kept as a member because the later callback needs it. Gareth must assign the mic to `session_context.virtualAudioMic` before joining the session.